The `name` field of a custom tool in Claude Managed Agents (beta) identifies a tool that your own code runs. It must be unique within the agent and 1–128 characters long, built from letters, digits, underscores, and hyphens. `get_order_status` is a valid example. The rule also covers MCP server tools that a self-hosted sandbox worker wraps as custom tools, so a server's name that breaks it has to be renamed.